**Q: I suspect a CAISey `citation_id` isn't safe to look up across different answers. Does the Claude for Financial Advisors plugin treat it that way too?**

It does. Each answer from CAISey, CAIS's assistant, has its own `citations` list, whose entries give a document, its pages and a `citation_id`. The CAISey rules in Anthropic's Claude for Financial Advisors plugin tell Claude to take the entry from the answer the value came from, never from another answer's list. The file `ask-caisey.md` gives the reason: one `citation_id` has pointed at two different pages in two answers. A value from a follow-up answer is therefore cited from the follow-up's list, and a value from the opening answer from the opening answer's list.